Five to ten minutes per practice area is the intended time for a clinic supervisor to author a guide that configures the student-facing skills in Anthropic's legal-clinic plugin. A clinic that works in more than one area, for instance housing and immigration, can keep multiple guides, one apiece. Both first authoring and later revision go through one command: `/legal-clinic:build-guide`, which the supervisor re-runs to revise.